**List pages capped at 20 with `view` set to `full`?**

*Bedrock memory store list call, `view` is `full`, never more than 20 items per page. Bug?*

That is the documented limit. In the beta Claude API on Amazon Bedrock, the `view` parameter (type `BetaManagedAgentsMemoryView`) controls whether each `memory` or `memory_version` in a response carries its `content`. When you set it to `full` on a list operation, each page holds at most 20 items.

List operations default to `basic`, so you only run into this particular cap when you choose `full` yourself. If you need just one known version, Retrieve a Memory Version fetches it by ID and uses `full` by default:

```
GET /anthropic/v1/memory_stores/{memory_store_id}/memory_versions/{memory_version_id}
```